**No files visible by default**

Zero files are visible at the start: access begins only when the user explicitly connects a folder. That is how file access works in Claude Cowork, the mode of the Claude desktop app for macOS and Windows. Setting it up in advance is optional, because the first request that involves files triggers a prompt. The initial choice is not final, since additional folders can be connected afterward.